`requireMention` is a setting inside each group chat entry of `access.json`, the config file of the iMessage plugin for Claude Code. Set to `true`, it makes the assistant respond in that group only when a message matches `mentionPatterns`, the file's list of regexes. A regex is the only available trigger because iMessage has no structured @mentions.

```jsonc
"groups": {
  "iMessage;+;chat123456789012345678": {
    "requireMention": true,
    "allowFrom": []
  }
},
"mentionPatterns": ["^claude\\b", "@assistant"],
```